**We're a partner shipping a product on the Claude Agent SDK. Do we have to mention Claude in the UI, and if we do, what wording is OK?**

Mentioning it is your choice, since Claude branding is optional for partners integrating the Claude Agent SDK. If you do refer to Claude, three forms are allowed:

* "Claude Agent", which is the preferred label in dropdown menus.
* "Claude" alone, provided it sits inside a menu that is already labeled "Agents".
* "{YourAgentName} Powered by Claude", for cases where your agent already has a name.

As an example, an existing agent named Scout could appear as "Scout Powered by Claude", and a dropdown entry would best read "Claude Agent".